**Q: I want to work through interface ideas with Claude visually. Do I have to script calls to the Claude API and render the results myself each round?**

No. Claude Design exists for frontend design work done outside the API. It gives you a canvas and design tools, and Claude generates designs there and iterates on them interactively. That matches the back-and-forth you describe. A getting-started article is at https://support.claude.com/en/articles/14604416-get-started-with-claude-design.

When your own application calls the Claude API to produce front ends, the approach is different: you add design guidance to the system prompt, such as Anthropic's sample `<frontend_aesthetics>` snippet covering typography, color and theme, motion, and backgrounds. Choose Claude Design for hands-on design sessions outside the API.